A backend developer has a Claude Code hook that persists a few variables through `CLAUDE_ENV_FILE`. After moving to a Windows machine, he has been retyping those values in his prompts, unsure whether commands run in PowerShell can see them.

They can on a recent enough version. Commands that Claude runs in Claude Code's PowerShell tool, which executes PowerShell natively, receive the variables that hooks persist through `CLAUDE_ENV_FILE`. The behavior requires Claude Code v2.1.296 or later, so the version is the first thing for him to check if a value seems to be missing. It is also subject to certain conditions, which the Claude Code documentation describes under "Persisted variables in PowerShell commands", so being on a new version does not by itself guarantee that every variable arrives.